**An A/B test that showed nothing, until guests slowed down**

A hotel concierge chat on Claude Sonnet 5.5 compared both prompt cache durations when 1 turn in 20 followed a pause, and saw no real difference. A new restaurant-menu feature now has guests pausing before 1 turn in 10.

The flat result matches Anthropic's measurements: on Sonnet 5.5 at 1 turn in 20, the 5-minute and 1-hour settings cost about the same, within run-to-run variation. At 1 turn in 10, the 5-minute setting cost 54% more, so the earlier test no longer justifies leaving it alone.

Switching models would not move the threshold much. The break-even is about 1 turn in 30 on Sonnet 5.5 and Claude Opus 5.5, and prices put it in the same range elsewhere, because every current model uses the same cache-write multipliers and a cache read costs at most a tenth of the input price.